The resource types `file` and `github_repository` attach uploaded files and GitHub repositories to a Claude Managed Agents (beta) session, and memory stores give it persistent cross-session memory. How these work depends on the environment type. In a self-hosted sandbox, created with `config: {type: "self_hosted"}` so that tools run in your own container, resource mounting and memory stores behave differently than in a `cloud` environment. Code written for one type should not be assumed to get the same mounting behavior in the other.